# Listing and streaming session thread events on Amazon Bedrock: a comparison

The Claude API's beta reference for Amazon Bedrock documents two endpoints for reading the events of a session thread. Both use the `GET` method, and both identify the thread with two path parameters: `{session_id}` for the session and `{thread_id}` for the thread under that session.

| | List Session Thread Events | Stream Session Thread Events |
|---|---|---|
| Method | `GET` | `GET` |
| Path | `/anthropic/v1/sessions/{session_id}/threads/{thread_id}/events` | `/anthropic/v1/sessions/{session_id}/threads/{thread_id}/stream` |
| What it does | Lists the thread's events | Streams the thread's events |
| Event types for a built-in tool call's result | `user.tool_result` or `agent.tool_result` | `user.tool_result` or `agent.tool_result` |

**Where they differ.** The two paths are identical up to the thread identifier and part only at the last segment. A path that ends in `/events` lists the thread's events, while a path that ends in `/stream` streams them.

**Where they agree.** Each endpoint carries the same warning, in the same words: "The result of a built-in tool call can be a `user.tool_result` event or an `agent.tool_result` event, so handle both." Moving from one endpoint to the other therefore does not remove the need to recognize two event types. Client code that looks only for `agent.tool_result` can miss a built-in tool result that arrives as `user.tool_result`, and code that looks only for `user.tool_result` has the opposite gap, whether the events were listed or streamed.